Ben runs a two-person startup and wants Claude Code to split a bloated file into smaller modules. He has a long list of requirements to include, and he doesn't want the run to continue all evening if the target proves hard to reach.

`/goal` in Claude Code sets a completion condition that a model checks after every turn. The condition can be up to 4,000 characters, which sets the room Ben has for his requirements.

To bound how long the goal runs, he includes a turn or time clause in the condition itself, such as `or stop after 20 turns`:

```text
/goal utils is split into modules under 300 lines each and npm test exits 0, or stop after 20 turns
```

The clause is part of the condition text, so it counts toward the 4,000 characters along with everything else he writes there.